Deleting the External Storage, the Admin API's record of your bucket, is step one of five for moving an Amazon S3 bucket to another KMS key in Enterprise Frontier Safeguards (beta). The procedure is for IAM roles that you created with your own tooling. After the delete, let the roles use the new key, adjust the new key's policy, and set the bucket's default encryption to that key. The last step is to register the bucket again and activate it.